**Comparing the four firm-knowledge capabilities in Litera for Claude**

Besides document comparison, the Litera connector for Claude offers four ways to reach a law firm's own data. They share one condition, since each requires the matching Litera Foundation product. They differ in the questions they cover.

**Firm AI Search** is powered by Litera Foundation. It takes plain-language questions about clients, matters, people, packets, and content across the firm and returns a table for review.

**Foundation 365** has three stated uses: listing clients, searching matters, and understanding relationships.

**Foundation Finance** handles questions about collections, billing, and other financial data.

**Foundation Scoping** deals with budgets. Users find budgets, review their summaries, details, and categories, check spend against budget, and look up clients, matters, and scoping codes.

Clients and matters appear under three of the four: Firm AI Search, Foundation 365, and Foundation Scoping. Money appears under two, with billing and collections in Foundation Finance and budgets in Foundation Scoping.

The connector's tool names show the same divisions through their prefixes. Six tools begin with `foundation__`:

```
foundation__nl_search
foundation__get_table
foundation__get_client_by_id
foundation__get_matter_by_id
foundation__get_packet_by_id
foundation__get_person_by_id
```

Two begin with `foundation365__`, and one begins with `foundation_finance__`:

```
foundation365__list_clients
foundation365__search_matters
foundation_finance__search_foundation_finance
```

Foundation Scoping has a separate group of tools under the prefix `foundation_scoping__`.